Roughly 1-3 seconds can pass between the moment a Claude Managed Agents (beta) session reports that it is idle and the moment its output files become visible through the Files API. A handler that finds nothing on its first attempt should try the listing again once or twice. The gap is an indexing lag, measured from the `session.status_idle` event to the files appearing in `files.list`.